A free website audit at https://automations.app/seo-optimizer/ is the suggested starting point before working with a set of 19 skills for search optimization and AI search readiness. The audit comes first and the skills follow. This recommendation opens the listing of SEO & GEO & AEO Optimizer - Automations.app, the plugin on the claude.com marketplace that supplies those 19 skills.